`cost_per_token` is the one field in the Claude Code ROI guide's `fetch-claude-metrics.sh` script that is calculated instead of fetched. The script takes the total cost retrieved from Prometheus, divides it by input tokens plus output tokens, and lets `bc -l` do the arithmetic. The line appears inside the JSON embedded in the script's `claude -p` prompt:

```bash
  \"cost_per_token\": $(echo "$TOTAL_COST / ($INPUT_TOKENS + $OUTPUT_TOKENS)" | bc -l)
```